**Migration paths on GKE versions before 1.37.2-gke.1325000**

GKE versions earlier than 1.37.2-gke.1325000 fall into two groups for self-hosted Claude Managed Agents sandboxes that still use the Agent Sandbox `v1alpha1` API:

| GKE version | APIs served | Action |
| --- | --- | --- |
| Before 1.36.3-gke.1767000 | `v1alpha1` | Hold automatic upgrades, then move to `v1beta1`. |
| 1.36.3-gke.1767000 or later, before 1.37.2-gke.1325000 | Both | Hold automatic upgrades and move immediately. |

The second group is more pressing because sandboxes that haven't moved can break there, even though GKE serves `v1alpha1` alongside `v1beta1`.